An IT administrator at a publishing house on a Claude Team plan has enabled skills from connected services for everyone. An editor who signs in with /login then adds a server herself inside Claude Code, and its skills don't work.

The admin switch has a narrower reach than he assumed. Skills over MCP is the beta feature that lets an MCP server deliver skills alongside its tools, and the Skills over MCP switch applies only to the organization's connectors. It doesn't cover MCP servers that members add directly in Claude Code. On Team and Enterprise plans, skills from those directly added servers work only if managed settings turn them on for members who sign in with /login. For the editor's server, managed settings are the place to make the change.